**A colleague claims the second leaf format of the Access Transparency log reworked the whole schema. True?**

No. In Anthropic's transparency log (beta, read through the Compliance API), a leaf version is a fixed set of fields, each marked required or optional. Versions `0x01` and `0x02` require the same 11: `id`, `type`, `created_at`, `accessed_at`, `organization_id`, `organization_uuid`, `workspace_id`, `accessor_department`, `reason_code`, `actor`, and `resource_details`.

The only difference in fields is on the optional side. Version `0x01` defines no optional field at all. Version `0x02` defines one, `user_profile_id`, which is the ID of the user profile that the accessed or preserved data was created under.